Providers may differ in which image formats and which audio formats they support. In the Model Context Protocol (MCP), schema version 2026-07-28, every image block and every audio block has to declare its format, with a value such as `image/png` or `audio/wav`. The field for that declaration is `mimeType`, and it cannot be left out of either `ImageContent` (an image provided to or from an LLM) or `AudioContent` (audio provided to or from an LLM).

```json
{
  "type": "audio",
  "data": "UklGRiQAAABXQVZFZm10IBAAAAABAAEARKwAAIhYAQACABAAZGF0YQAAAAA=",
  "mimeType": "audio/wav"
}
```